Adding up only the rows that have a project ID can leave part of a Claude Enterprise organization's cost unassigned. Most usage from before reporting by project became available to the organization has no project, and the same is true for part of the cost of every claude.ai Research run. The Usage and Cost Analytics API's beta reports by project and project tag show such cost with `null` as the project, and a chargeback plan needs to account for those rows.